**`ANTHROPIC_API_KEY` takes precedence over a sign-in**

`ANTHROPIC_API_KEY`, the environment variable for a Claude API key, overrides credentials obtained with `ant auth login` whenever it is set. That command is the browser sign-in of the `ant` CLI. The rule covers the Claude SDK and the CLI alike: each picks up the signed-in credentials automatically only while the variable is not set.